**Rewriting tool results with your own summaries**

To swap tool output in a Claude API conversation for text your own code produces, work on a deep copy so the original list is unchanged. Visit user messages with list content, and pass every block of type `"tool_result"` through a function you provide, here `summarize`:

```python
pruned = copy.deepcopy(messages)
for m in pruned:
    if m["role"] == "user" and isinstance(m["content"], list):
        for block in m["content"]:
            if block.get("type") == "tool_result":
                block["content"] = summarize(block["content"])
```

Models that run a preserved thinking check can reject the request unless thinking blocks following the changed result are removed too. The Claude Cookbook packages this Python logic as `prune_tool_results(messages, summarize)`.